A freelancer who looks after a hardware store's website was planning to start by rewriting all the copy. The store's owner asks whether that is really the first job.

Usually it's the last. The audit checklist of the seo-ai-visibility skill, in Anthropic's Small Business plugin, scores findings by impact and effort and gives a usual order of fixes that it says holds for most small sites:

1. Unblock crawlers, the programs that fetch pages automatically, that are accidentally disallowed.
2. Fix content that only renders in JavaScript.
3. Correct wrong or contradictory facts.
4. Add schema.org structured data, which is machine-readable markup.
5. Publish llms.txt.
6. Claim and complete business listings.
7. Fix titles and meta descriptions.
8. Rewrite thin or unanswering content.

The order is a usual pattern for most small sites, not a rule for every one.